Fixing a broken n8n workflow no longer has to depend purely on reading documentation or asking in community forums. A user can explain what went wrong in chat and receive help with the repair, inside the product where the assistant has context about the workflow. According to a Claude customer case study, this debugging help comes from the same interface that creates workflows: n8n's AI Workflow Builder, powered by Claude.